**Q: Long session, heavy prompt caching, and my Claude model has no per-message effort. What do I do about effort?**

Choose one effort level when the session begins and send that same top-level `output_config.effort` on every Messages API request.

Per-message effort, which changes the level through a `system` message in `messages`, is the approach that preserves the prompt cache. Without it, the remaining way to switch levels is a new top-level value on the next request. That value shapes the rendered prompt, so altering it can invalidate cached prefixes from earlier turns. Evaluate the levels on your workload beforehand, then commit to the one that fits the session as a whole.